**A pairing session on paused calls in Managed Agents (PHP SDK)**

Two developers are reading a PHP loop that tails a Claude Managed Agents session.

**Ines:** The session went idle and my loop exited, yet the agent never finished its job.

**Tobias:** Look at `$event->stopReason->type` on that `session.status_idle` event. When it reads `requires_action`, the session is waiting for your code. You keep streaming and answer each call at its own event. Only a different stop reason means break and `$stream->close()`.

**Ines:** One of those calls is my `run_tests` custom tool.

**Tobias:** Then it arrived as an `agent.custom_tool_use` event, and you reply with `user.custom_tool_result`. Read `evaluated_permission` before anything else. An `ask` has to be confirmed before the tool runs. A `deny` is never run and never answered.

**Ines:** What does the reply look like once the call is cleared?

**Tobias:** It has a type, the ID of the tool-use event, and content blocks:

```php
$client->beta->sessions->events->send(
    $session->id,
    events: [
        [
            'type' => 'user.custom_tool_result',
            'customToolUseID' => $event->id,
            'content' => [['type' => 'text', 'text' => 'All 42 tests passed.']],
        ],
    ],
);
```

**Ines:** Suppose my process was down when a tool call paused.

**Tobias:** A new stream won't replay it, since it delivers only what happens after it opens. The call shows up in the listed history. Any `ask` there without a confirmation or a result needs a decision, exactly like one that arrives live:

```php
ManagedAgentsUserToolConfirmationEventParams::with(
    result: approve($event) ? 'allow' : 'deny',
    toolUseID: $event->id,
)
```

That object goes in the `events` array of the same `send` call. You write `approve()` yourself, and it should deny when nobody is watching the run. The class is in `Anthropic\Beta\Sessions\Events`, and this form of `::with()` needs PHP SDK 1.0.0 or later.